**Entry rule of the staircase walk**

In an eval-driven search for a cheaper Claude configuration, the entry rule says where the staircase walk over model tier (rows) and effort (columns) begins: at low effort on the highest new-generation tier that is cost-plausible, meaning it survived the cost screen. The rule rests on three grounds. From that corner, a pass and a fail each point to a single next move. The cell is that tier's cheapest, so the first probe has a bounded budget. The top row also works as a regime test, showing whether savings are available on this eval at all.